**Changing or clearing one setting on a Claude Tag channel**

To make a Slack channel in Claude Tag inherit a setting again, a caller sends that setting as null, which clears the stored value. Settings that should stay as they are can simply be omitted. The request succeeds or fails as a whole, because one refused value means that none of the request's settings is stored. Group direct messages are the exception: they accept no settings and answer with 400. This partial update is Update Slack Channel in Anthropic's beta API, `POST /v1/organizations/claude_tag/slack_channels/{id}`.